Late in planning, a sailing-charter company decides that its itinerary assistant should encrypt data with the company's own key. The developer's AWS access was approved a week earlier, when the plan covered only a bucket and a workspace.

That access request needs one more item. When setting up Enterprise Frontier Safeguards (EFS), a beta feature, on Claude Platform on AWS, the IAM principal that attaches a customer-managed key must hold the KMS permissions for that key, in addition to the other setup permissions.

A customer-managed key is one that you create in AWS KMS, in the workspace's region, and register with Anthropic under **Encryption keys**. It is optional: without one, the workspace uses an Anthropic-managed key. Attaching it is permanent, turns off some features and can permanently turn on Access Transparency, so the developer should read the limitations before saving.